**We have several Workspaces in the Claude Console. Do I have to add our org Admins as admins to each one by hand?**

You don't need to. The Claude Console has roles at two levels: organization-level roles, which act as a baseline, and Workspace roles, which can grant additional permissions inside particular Workspaces. Organization Admins automatically receive Workspace Admin permissions in all Workspaces, so there is no per-Workspace assignment to make for them.

Keep that reach in mind when you assign the organization Admin role, because it carries Workspace Admin permissions everywhere. For someone who should administer only certain Workspaces, you can instead leave them as a User at the organization level and grant Admin permissions within those specific Workspaces.